An operations engineer at a freight brokerage is drafting a runbook for a Claude Enterprise MCP tunnel that was deployed with the firm's own dedicated certificate authority (CA) and key. Her draft removes the old CA first.

The **Replace your own CA** procedure saves that for near the end, because requests fail immediately on installs that still use a revoked CA. The sequence is:

1. Record the old CA's fingerprint.
2. Create the new CA.
3. Add it to the tunnel with an Owner.
4. Issue a server certificate from it.
5. Check the certificate, then restart or reload the proxy.
6. Move the new `ca.key` to your secrets manager.
7. Test the tunnel with a tool call once each install serves the new certificate.
8. Have an Owner revoke the old CA.

Helm installs then delete the old CA's Secret in each cluster.